Marta teaches piano and has been a Function member for a while. Whenever a question about her bloodwork comes up, she opens her Function account in one tab, copies a few numbers, and pastes them into a Claude chat in another. She would like Claude to see the results without the copying.

The Function integration, listed in Claude as the "Function Health" connector, fits her situation. It lets Function members securely view their lab test results, ask health questions, and get nutrition plans inside Claude. The integration relies on Claude's ability to use remote connectors.

Marta needs a Claude Pro, Max, or Ultra plan in the United States. She enables the connector under Settings > Connectors on Claude.ai or the Claude Desktop App, logs in with her Function credentials, and then asks her questions directly in chat.